Task creation in SEP-2663, the Model Context Protocol (MCP) Tasks Extension proposal created 2026-04-27, is strongly consistent. A client that receives a task handle therefore never has to call `tasks/get` speculatively to work out whether the task was silently dropped or merely not created yet. The tradeoff is higher latency in distributed systems that did not already work this way, accepted in exchange for simpler client implementations and one less source of undefined behavior. SEP-2663 is Final and historical; consult the current MCP specification for binding requirements.